An internal dashboard for Claude Models on Google Cloud (Anthropic managed) might need two things: the rate limits in force and the amount consumed and spent. A person can look these up by opening the Claude Console, where `platform.claude.com/spending/rate-limits` lists the limits and the **Usage** and **Cost** pages report consumption and spending. Code needs an API for each job. Limits come from the Rate Limits API, while usage and cost figures come from the Usage and Cost Analytics API, a beta feature whose calls `roles/claude.admin` permits.